To work out why adding a colleague failed, Amara's script at a nonprofit searches the raw response text for words like "limit". The match is fragile, and she wants a dependable place to look.

For the Claude API's Create Workspace Member endpoint (`POST /v1/organizations/workspaces/{workspace_id}/members`), which adds a user to a Workspace, that place is `error.details.error_code` in the response body. The endpoint's own codes appear there: `workspace_member_limit_exceeded` (HTTP 400, meaning that the workspace has reached the member limit Anthropic set for it) and `sandbox_egress_restricted` (HTTP 403).

```bash
code=$(jq -r '.error.details.error_code' response.json)
case "$code" in
  workspace_member_limit_exceeded) echo "member limit reached" ;;
  sandbox_egress_restricted) echo "sandbox_egress_restricted (403)" ;;
  *) echo "other error" ;;
esac
```

The last branch matters because those two codes are not the only failures. Like any method of the Claude API, this endpoint can also return the general HTTP errors.